**My Python client logs every Claude Compliance API delete 403 as "missing scope". A reviewer says that's too coarse. Is it?**

It is. An organization's compliance settings, not the key's scopes, can refuse two calls: `DELETE /v1/compliance/apps/projects/{project_id}` on a project in the new projects experience, and `DELETE /v1/compliance/apps/chats/files/{claude_file_id}` on one of its files. The two calls word their messages differently, so identify the refusal by `error.details.error_code`:

```python
# body is the parsed JSON error response
code = body["error"].get("details", {}).get("error_code")
refused_by_settings = code in (
    "organization_requires_own_api_key",
    "organization_compliance_restricted",
)
```

Some 403s carry no error code, and for those you have to read the message.